# Design note: ownership and versioning around MCP Server Cards

**Scope.** Our indexer reads both MCP Server Cards (static descriptions of remote Model Context Protocol servers, from SEP-2127, created 2026-01-21, Final) and MCP Registry entries in the `server.json` format. This note records what we depend on.

**Decision 1: `schema.ts` is authoritative.** The whole Server Card specification is kept in the `modelcontextprotocol/experimental-ext-server-card` repository on GitHub. Its TypeScript file `schema.ts` is the single source of truth, while `schema.json` is generated and the discovery mechanics in `docs/discovery.md` are likewise derived from it.

**Decision 2: we track the current specification.** Repository snapshot `526201bb` captured the contract that was considered during SEP review. Implementers should follow the current, versioned extension specification instead of that historical snapshot. SEP-2133 allows extension maintainers to evolve the specification independently as long as backward compatibility is preserved, and a breaking change requires a new extension identifier.

**Decision 3: shared concepts get a thin mapping, not a merged type.** For identity, documentation and remote endpoints, cards and `server.json` use compatible metadata and field names where practical. That cuts needless translation, yet each owner evolves its schema on its own, so we do not assume the formats are identical.

**Decision 4: we expect overlap between inputs.** A Registry entry can reference a card's remote information or embed it, so the same endpoints may arrive by both routes.

**Decision 5: `_meta` is read narrowly.** Vendors can attach installation hints directly to a card through namespaced `_meta`, and we may surface those. The field holds non-standard metadata only. We never interpret it as MCP capabilities or negotiated extension support, since it is not used for those and does not replace standardized fields for them.